**Q: Checking my teardown order for a Zoom Linux bot: unsubscribe from the media streams first, then stop raw recording. Correct?**

Correct, that matches the `RecordingSession::stop()` sample in the Meeting SDK Bot (Linux) guide, which belongs to the partner-built Zoom plugin in the anthropics/knowledge-work-plugins repository. The bot calls `unSubscribe()` on the audio helper and then on the video renderer, in each case only if the object exists. After that it fetches the meeting recording controller and, if the controller is not null, calls `StopRawRecording()`.

```cpp
void stop(IMeetingService* meetingService) {
    if (audioHelper) {
        audioHelper->unSubscribe();
    }
    if (videoRenderer) {
        videoRenderer->unSubscribe();
    }

    auto* recordCtrl = meetingService->GetMeetingRecordingController();
    if (recordCtrl) {
        recordCtrl->StopRawRecording();
    }
}
```